Two million input tokens plus one million output tokens come to $56 USD at one Claude fast mode rate and $70 USD at another, before other multipliers. The lower total uses $8 input and $40 output per million tokens, the rate for Claude Opus 5.5 and Claude Opus 5.6. The higher total uses $10 and $50, which belong to Claude Opus 5 (fast mode in research preview). Fast mode means higher output speed at premium pricing. On Claude Models on Google Cloud (Google managed), this arithmetic doesn't apply, since pricing for fast mode is Google Cloud's to set.